When an MCP App running inside Claude wants to move from its place in the conversation to a larger view, or back again, it asks for the switch with `ui/request-display-mode`. The choices that Claude makes available are `inline` and `fullscreen`. Both sides state their support during the `ui/initialize` exchange: the host replies with its own supported modes after the app has declared its modes through `appCapabilities.availableDisplayModes`.